**When Claude Managed Agents became usable from the Java SDK**

A Java project that needs SDK support for Claude Managed Agents depends on a change made on 2026-04-08. A project that wants the Bedrock Mantle client depends on a change made that same day. Both were introduced by a single release of the Anthropic Java SDK, version 2.22.0.